# Decision guide: new CA or existing CA for an MCP tunnel?

When you supply your own certificates for a Claude Enterprise MCP tunnel, you either reuse a certificate authority (CA) or create one. Work through these questions in order.

**Does the tunnel have a setup token?** If so, revoke it and check the tunnel's CAs before any certificate work. This holds for both "Your own CA" and "Your own server certificate".

**Using "Your own CA"?** Reuse the `ca.crt` and `ca.key` that you made for this option if the CA is active on the tunnel and setup hasn't refused it; several clusters can share one this way. Otherwise, create a tunnel-only CA in a new, empty directory and add it with an Owner:

```bash
(umask 077; openssl req -x509 -newkey ec -pkeyopt ec_paramgen_curve:secp384r1 \
  -pkeyopt ec_param_enc:named_curve -nodes -sha384 -days 1825 -keyout ca.key -out ca.crt \
  -config <(printf '%s\n' '[req]' prompt=no distinguished_name=dn x509_extensions=ca \
    '[dn]' 'CN=MCP Tunnel CA' '[ca]' basicConstraints=critical,CA:TRUE,pathlen:0 \
    keyUsage=critical,keyCertSign,cRLSign subjectKeyIdentifier=hash))
```

Your company CA is never the right candidate, because read access to `data/` (Docker Compose) or the namespace's Secrets (Kubernetes) exposes the key. The 1825 days give a 5-year life, and the replacement must happen more than 90 days ahead of expiry.

**Using "Your own server certificate"?** An active CA that you created for this option should be reused, since the tunnel has two places for CAs and a new one takes one of them. With none available, create a self-signed root dedicated to the tunnel, save it as `ca.crt`, and add it with an Owner. Either way, `tls.crt` and `tls.key` are issued directly from that CA for `*.<your-tunnel-domain>` or for each route's hostname, such as `docs.abc123.tunnel.anthropic.com`.